A draft for a coworking space's room booking assistant lists all of its Slack values in one flat row: the access token, the renewal token, the app's ID and the renewal address. A teammate reviewing the Ruby code suspects that the shape is wrong.

The teammate is right. In a Claude Managed Agents vault, a store of credentials for MCP servers, an `mcp_oauth` credential keeps its token-refresh settings in a `refresh` hash nested inside `auth`:

```ruby
auth: {
  type: "mcp_oauth",
  mcp_server_url: "https://mcp.slack.com/mcp",
  access_token: "xoxp-...",
  expires_at: "2026-04-15T00:00:00Z",
  refresh: {
    token_endpoint: "https://slack.com/api/oauth.v2.access",
    client_id: "1234567890.0987654321",
    scope: "channels:read chat:write",
    refresh_token: "xoxe-1-...",
    token_endpoint_auth: {type: "client_secret_post", client_secret: "abc123..."}
  }
}
```

So `token_endpoint`, `client_id`, `scope` and `refresh_token` move down a level, and `access_token` and `expires_at` stay directly in `auth`. The Ruby SDK receives this argument in `client.beta.vaults.credentials.create`.